Matching transfer credits for a university registrar means hundreds of course lookups in one conversation on Claude Sonnet 5.5. The history keeps swelling, and the developer considers overwriting old lookups with short summaries in application code.

Claude Sonnet 5.5 is a model with preserved thinking: editing an earlier tool result invalidates the thinking blocks after it and can produce a 400 error. The way to shrink the conversation on such a model is server-side compaction on the Claude API, which summarizes history so a long loop doesn't carry all of it forward. Neither server-side compaction nor server-side context editing, which clears stale tool results, counts as rewriting a tool result.

Compaction does not remove every risk. Any turns the application keeps after the summary follow their own rules on when thinking is sent back and when it is removed, so a request can still fail.